**Decision guide: matching a document to a Claude task**

At an investment firm, compliance and legal material arrives in several forms. Anthropic's guide "The AI investment firm" pairs each of the forms below with a specific task for Claude.

**If you have an expert-call transcript,** the task is screening for material nonpublic information (MNPI). Claude flags possible MNPI, and the compliance officer then reviews the flags.

**If you have a question about the compliance manual,** take it to the assistant that relays trade pre-clearance decisions to employees. According to the guide, that same Claude assistant can answer manual questions with citations to its sources.

**If you have a side letter or a limited partnership agreement (LPA),** the task is extraction. Claude pulls the terms into an obligations matrix. The team then relies on that matrix when handling most-favored-nation elections, checking fees, and reporting to investors.

**If you have an outbound deck or letter,** Claude compares it with the SEC Marketing Rule. The guide calls this check a first pass.

**If you have a new regulatory release,** Claude maps it to the compliance calendar and to the policies that it affects.

Each input therefore has its own output: flags for a transcript, a cited answer for a policy question, a matrix for investor terms, a first-pass check for marketing materials, and a mapping for a regulatory release.